The Claude API's `count_tokens` takes care of token measurement for prompts and files. It reports how many tokens the content contains and stops there, without running inference, so the model produces no answer. In a cost review this supplies the token side of an estimate, for example the size of a long prompt or a reference file. The dollar side needs current per-model rates, which come from Anthropic's Pricing page.